A company might build on the Claude Platform while its staff also use Claude Enterprise. Such a company can provision two credentials: an Analytics API key for the Claude Enterprise Analytics API and a Console Admin API key for the Claude Code Analytics API, with each API supplying its own data. Reusing the Console key for Enterprise analytics does not work, because a Console Admin API key (`sk-ant-admin01-...`) cannot call that API.